Every month the same fuel and toll charges show up on the card of Kenji's courier business. He wants to know if a tool can deal with incoming bank transactions, work with rules for them, and offer a way back from a mistake.

The Intuit QuickBooks Plugin for Claude lists tools prefixed `bank_feed_` for this area. Among them are:

```
bank_feed_categorize
bank_feed_get_match_candidates
bank_feed_list_connections
bank_feed_list_transactions
bank_feed_review
bank_feed_sync
bank_feed_transaction_import_start
bank_feed_undo
```

Four more deal with rules:

```
bank_feed_create_rule
bank_feed_list_rules
bank_feed_update_rule
bank_feed_delete_rule
```

By name, `bank_feed_categorize` and `bank_feed_get_match_candidates` correspond to the plugin's categorizing and matching of transactions as they arrive from connected bank and card accounts. The rule tools cover creating, listing, updating and deleting rules, and `bank_feed_undo` is the entry that speaks to Kenji's last question.